**RSA or EC, and how long a validity? I need to generate the CA for an MCP tunnel myself and don't know which parameters to pick.**

For the "Your own CA" option on a Claude Enterprise MCP tunnel, the reference command makes an elliptic-curve key on secp384r1, signs with SHA-384, and sets validity to 1825 days (5 years). Run it with OpenSSL 3, in bash or zsh, in a new, empty directory:

```bash
(umask 077; openssl req -x509 -newkey ec -pkeyopt ec_paramgen_curve:secp384r1 \
  -pkeyopt ec_param_enc:named_curve -nodes -sha384 -days 1825 -keyout ca.key -out ca.crt \
  -config <(printf '%s\n' '[req]' prompt=no distinguished_name=dn x509_extensions=ca \
    '[dn]' 'CN=MCP Tunnel CA' '[ca]' basicConstraints=critical,CA:TRUE,pathlen:0 \
    keyUsage=critical,keyCertSign,cRLSign subjectKeyIdentifier=hash))
```

It writes `ca.key` and `ca.crt`, with the common name `MCP Tunnel CA`. Use this certificate authority for this tunnel only, because its key goes into the deployment, where anyone who can read the namespace's Secrets can read it.